**Q: How did Claude Code get its web and network abilities? I'm curious about the order things shipped in.**

Version 0.2.70 of Claude Code made network commands like `curl` available for Claude to use and let Claude run multiple web queries in parallel. That release also changed interruption: pressing ESC once immediately interrupts Claude in Auto-accept mode.

Web search came afterward, in version 0.2.105, whose changelog entry reads "Claude can now search the web". Version 0.2.105 also moved system and account status to the `/status` command. So `curl` and parallel web queries (0.2.70) preceded web search (0.2.105).